After a weak quarter at a restaurant chain, Aisha must cut her forecasts, and her boss will ask which assumptions moved and for what reason.

The third step of the `model-update` skill in Anthropic's `anthropics/financial-services` repository, "Revise Forward Estimates", gives her a format. It compares old and new estimates for the current fiscal year (FY) and the next one:

```
| | Old FY Est | New FY Est | Change | Old Next FY | New Next FY | Change |
|---|---|---|---|---|---|---|
| Revenue | | | | | | |
| EBITDA | | | | | | |
| EPS | | | | | | |
```

EBITDA means earnings before interest, taxes, depreciation and amortization, and EPS means earnings per share. Claude then states each key assumption change as old → new with a reason, covering the revenue growth rate and the margin assumption. It also lists any new items, such as restructuring charges or one-time gains.